**Q: I kicked off the re:Invent long-horizon coding agent demo fifteen minutes ago and there's still nothing on its output branch. I figure that's normal?**

It is. The CLAUDE.md of the archived anthropics/riv2025-long-horizon-coding-agent-demo repository notes that the agent takes 20 to 30 minutes before its first commit, because it builds up a large batch of files before committing. The file's configuration as of 2026-02-26 lists the agent's model as `us.anthropic.claude-opus-4-6-v1`.

Once commits exist, a background push loop and a post-commit hook handle pushing them. The generated app goes to the `agent-runtime` branch, so seeing no agent commits there at the fifteen-minute mark is within the expected delay.